STDIO servers are the kind of Model Context Protocol (MCP) server that the beta MCP connector in Claude's Messages API cannot connect to directly. A local server that communicates over STDIO falls outside its reach. The connector requires a server that is publicly exposed through HTTP, using either the Streamable HTTP transport or the SSE transport, and the `url` in the server's `mcp_servers` entry must start with `https://`.

```json
{
  "type": "url",
  "url": "https://example-server.modelcontextprotocol.io/sse",
  "name": "example-mcp"
}
```